# Questions an incident lead asks about Claude Tag on-call

**Does Claude take over our pager rotation?**
No. With Claude Tag on-call, available on the Team and Enterprise plans, your team's rotation continues unchanged and Claude works beside the person on call. Its part in Slack incident response is to watch monitoring tools and post findings, or to join incident channels and investigate with you.

**Do we have to choose between alert watching and incident investigation?**
Both can be active together, or you can use just one. **Watch your alerts** sends what Claude finds in your monitoring tools to a channel of your choice. **Join incident channels** puts Claude in the incident channels you pick.

**Will someone need to tag Claude during an outage?**
Not under **Join incident channels**, where Claude investigates with the team without waiting for a tag.

**Can Claude do the configuration for us?**
The setup page at `claude.ai/oncall` has a **Chat to set up on-call** button as an alternative to filling in the setup cards. Claude asks how your team runs incidents, then builds the on-call from your replies.

**I have the Admin role on our Enterprise plan. Why is On-call missing from my Code sidebar?**
Enterprise limits setup to Owners and Claude Tag admins, and the latter are members with a custom role in which **Claude Tag Admin** is set to **Can manage**. Holders of the built-in **Admin** role, channel managers, and all other members neither see **On-call** nor can open setup.